**Q: My understanding is that quick jobs like summarizing a note can stay on Apple's local models, even in an app that also uses Claude. Correct?**

That's correct. Apple's Foundation Models framework, which gives developers native access to models from Swift, can tap Apple's on-device models for fast, local tasks. Anthropic names summarization and extraction as examples of that kind of work. The Swift package Anthropic announced on June 8, 2026 adds a second option through the same framework: the app can hand a request to Claude when it calls for multi-step reasoning, code generation and more, while the quick local tasks continue to run on Apple's on-device models.